Warehouse staff at a bicycle parts distributor talk to an assistant that adjusts stock counts through a tool defined with strict tool use. The developer's loop runs every tool call it finds in a reply. A teammate suggests that if a reply is ever flagged as off-schema, the code could patch the arguments and go ahead.

That workaround is the wrong move. The Claude Messages API marks the rare reply that doesn't match your schema with `stop_reason` set to `schema_enforcement_failed`, a value that models later than Claude 5.5 can return for strict tool use or structured outputs. The response should be discarded, and none of its tool calls should run. Check the stop reason in Python before executing anything:

```python
def process(response):
    if response.stop_reason == "schema_enforcement_failed":
        return None  # discard; run no tool calls
    if response.stop_reason == "tool_use":
        return execute_tools(response.content)  # your own tool code
```